A freelance translator on a Claude Pro plan hears from a friend that she can now give Claude a stream of requests in a single conversation and have it run them side by side in the cloud. He looks in his own account and finds nothing like it, and wonders whether he bought the wrong plan.

What his friend described is the new version of Claude projects, in which a project is one conversation and Claude splits the work into parallel threads. His plan qualifies: the new version is rolling out in beta on Pro, Max, and Ultra plans, in chat, Cowork, and Claude Code.

The rollout happens in stages, so two people on eligible plans may not get it at the same time. A user who doesn't have access yet can join the waitlist, which is the translator's next step.